**Leaving Claude Opus 5 for Claude Opus 5.6. Effort and fast mode: anything to do?**

Yes to both. Set the effort level explicitly in your Messages API requests, since the default effort on Claude Opus 5.6 is lower than on Claude Opus 5. A given level also doesn't mean the same amount of thinking on every model. Then review any request that asks for fast mode.

The two steps cover different sets of starting models:

- **Set effort explicitly:** Claude Opus 5, 4.8, 4.7, 4.6, 4.5, Claude Sonnet 5.5, and Claude Sonnet 5.
- **Check fast mode requests:** Claude Opus 5.5, 5, and 4.6.